**Can I trace a memory change back to a session?**

*Something got written to one of our memories on Amazon Bedrock and I'd love to know where it came from. Is `created_by` just a name string?*

In the example response for Retrieve a Memory Version, a beta Claude API endpoint on Amazon Bedrock, `created_by` is an object, not a string:

```json
"created_by": {
  "session_id": "sesn_011CZkZAtmR3yMPDzynEDxu7",
  "session_thread_id": "sthr_011CZkZVWa6oJjw1rgXZpnBt",
  "tool_use_id": "sevt_011CZkZHLu7fYzm1hXNPeRjv",
  "type": "session_actor"
}
```

Its `type` is `"session_actor"`, and it carries three IDs: `session_id` (`sesn_...`), `session_thread_id` (`sthr_...`), and `tool_use_id` (`sevt_...`). A memory version records one change and who made it, so in this example the change is tied to a session, a thread, and a tool use. That example shows only the `session_actor` shape.